Developers who build with Apple's Foundation Models framework gained a way to reach Claude from inside that framework on June 9, 2026. The means is a new Swift package, which carried beta status when it was announced. Anthropic published the news on the claude.com changelog under the title "Call Claude from Apple's Foundation Models framework".